**I'm building an approval bot for Claude Enterprise usage requests. My plan is to fetch each requester's current limit and spend separately before deciding. Is there a shortcut?**

Usually you can skip that extra call. In the Spend Limits API, a spend limit increase request with status `pending` normally includes a live `spend_summary`. It shows the requester's effective spend limit (the one that currently applies to them) and their period-to-date spend, which is enough to make a decision.

Handle one edge case: `spend_summary` might be `null` on a pending request if it could not be computed. Your bot can then read the member's row from `GET /v1/organizations/spend_limits/effective`. Approved and denied requests have a `null` summary. Reading requests takes an Enterprise Admin API key with `read:spend_limits`.